After provisioning, a team lead notices a new generated file in the project folder and asks whether it belongs in version control. In Anthropic's road trip planner quickstart for Claude Managed Agents, that file is `claude-lock.json`. The `ant apply` command records every resource ID in it, and the app reads it.

`ant apply` never touches a secret. That is why `setup.sh` has a later step, which puts the National Park Service and Windy keys into the vault as credentials.

On the version control question, the answer depends on the project. The `anthropics/claude-quickstarts` repository ignores `claude-lock.json`, since every reader creates their own resources. For a project of your own, the quickstart's README says to commit it.